**`BetaManagedAgentsMcpOAuthUpdateParams`: new values for a stored OAuth credential**

`BetaManagedAgentsMcpOAuthUpdateParams` sets a new `accessToken`, `expiresAt` and `refresh` on an MCP OAuth credential that already sits in a Claude Managed Agents vault, the beta store for MCP server credentials. Its `refresh` value comes from a second update class in the Anthropic Java SDK, `BetaManagedAgentsMcpOAuthRefreshUpdateParams`, which sets the new `refreshToken`. Both are separate from the classes used at creation.

```java
var newAuth = BetaManagedAgentsMcpOAuthUpdateParams.builder()
    .accessToken("xoxp-new-...")
    .expiresAt(OffsetDateTime.parse("2026-05-15T00:00:00Z"))
    .refresh(BetaManagedAgentsMcpOAuthRefreshUpdateParams.builder()
        .refreshToken("xoxe-1-new-...")
        .build())
    .build();
```